The AirOps plugin in the Claude marketplace on claude.com lists twelve tools. In the order that the listing gives them, they are `list_workspaces`, `list_brand_kits`, `get_brand_kit`, `list_brand_kit_competitors`, `list_personas`, `list_topics`, `list_aeo_prompts`, `get_prompt_answers`, `query_analytics`, `list_pages`, `get_page_details` and `get_page_prompts`. The listing describes the plugin as giving access to a user's workspaces, Brand Kits and AEO analytics.